A data team lead at a publishing house is wary of splitting one job among several agents. She asks how they would share their work, whether the one in charge can follow up partway through, and how she would reconstruct what happened afterward.

Multiagent orchestration in Claude Managed Agents, where a lead agent delegates pieces of a job to specialist agents, has an answer for each question. The specialists work in parallel on a shared filesystem and contribute to the lead agent's overall context. The lead agent can check back in with other agents mid-workflow, because events are persistent and every agent remembers what it has done. For the reconstruction, every step can be traced in the Claude Console: which agent did what, in what order, and why. That trace shows how the task was delegated and executed. The feature was in public beta as of May 19, 2026.